**Name or lifespan? A decision guide for Claude model questions**

Two pages in the Claude Platform docs deal with the model string in a request, such as `claude-opus-5-5` for Claude Opus 5.5 on the Claude API. Decide which kind of question you have before opening either one.

*The question is about what the string means.* Examples: "What is an alias?", "How does a pinned snapshot work?", "How are model IDs versioned?" Open "Model IDs and versioning" at https://platform.claude.com/docs/en/about-claude/models/model-ids-and-versions. Its subject is the mechanics of model IDs, aliases and pinned snapshots.

*The question is about how long the model lasts.* Examples: "Is Claude Opus 5.5 still supported?", "What retirement commitment applies to it?" Open "Model deprecations" at https://platform.claude.com/docs/en/about-claude/model-deprecations. Its subject is each model's lifecycle status and retirement commitments.

*The question mixes both.* A developer who asks "If I pin a model, how long can I depend on it?" has asked two things. The pinning half belongs to the versioning page. The duration half belongs to the deprecations page.

Claude Opus 5.5 shows why the split matters. Its ID varies by platform: `claude-opus-5-5` on the Claude API and Microsoft Foundry, `anthropic.claude-opus-5-5` on Amazon Bedrock, and `global.anthropic.claude-opus-5-5` on Amazon Bedrock (bedrock-runtime). None of those strings states a lifecycle status. The status is a separate fact: Claude Opus 5.5 is Active (legacy), was released on September 22, 2026, and retires no sooner than September 22, 2027. It is still available, and Anthropic suggests considering a migration to Claude Opus 5.6, the current Opus model.